A user who doesn't want to be asked for confirmation before a QuickDesign generation can say so up front by writing `--yes`, `proceed`, `auto`, `--no-confirm` or a similar marker in the original request. Running Claude Code in auto mode also removes the wait. Outside those two cases, Claude presents its plan summary and starts nothing until the user answers "go". The rule belongs to Gate 1, the plan-summary confirmation in the QuickDesign skill from the anthropics/claude-plugins-community repository.